**`BetaSystemMessageParamContent` and its non-beta counterpart (Claude API, C# v13)**

`BetaSystemMessageParamContent` holds the content of a beta system message in version 13 of the C# `Anthropic` SDK (API version `2026-10-21`). It accepts either a string or a list of `SystemMessageContentBlock`. Outside beta, the matching class is `SystemMessageParamContent`, which accepts a string or a list of `TextBlockParam`. The general block lists do not fit system content anymore: neither `List<ContentBlockParam>` nor `List<BetaContentBlockParam>` converts to it.